While logging traffic for a lecture-capture tool, a university IT technician keeps seeing small messages from Zoom that contain no audio or text, only a number 12 and a time value. He wonders whether they need an answer.

They do. In the RTMS lifecycle guide from the partner-built Zoom plugin (anthropics/knowledge-work-plugins), `msg_type: 12` is a keep-alive request, also called a heartbeat. RTMS, which streams Zoom meeting media to a server, uses a signaling WebSocket and a media WebSocket, and both send these requests. The client replies on whichever socket the request arrived on, using `msg_type: 13` and copying the request's `timestamp`. On the signaling socket the reply looks like this:

```javascript
case 12:  // Keep alive request
  signalingWs.send(JSON.stringify({
    msg_type: 13,
    timestamp: msg.timestamp
  }));
  break;
```

His media handler needs the same case, sending the reply through `mediaWs.send` instead.